Aoife runs operations for a yoga teacher whose Kajabi business has outgrown one person. She needs to label and group the audience, schedule a live workshop, automate some repeated steps and bring a new colleague onto the account. Her worry is that Claude can only help with writing content.

The tool list of the Kajabi connector for Claude goes further than content. It also includes `create_segment`, `create_tag`, `create_automation`, `create_event` and `add_account_user`. Against Aoife's list, `create_tag` and `create_segment` create tags and segments, `create_event` creates an event, `create_automation` creates an automation, and `add_account_user` adds a user to the account. All five appear under Tools on the Kajabi listing in the Claude marketplace, which describes the connector as letting Claude manage a creator business directly inside Kajabi. Aoife selects "Add to Claude" there to begin.